An automated tester clicks through a school's enrollment portal each night, consults a second model when a flow looks odd, and works within a budget set for each run. The QA engineer behind it wants to move to Claude Opus 4.8 but won't if any of those three pieces lags behind.

None did. On May 28, 2026, the launch day of Claude Opus 4.8, three Claude Platform features each added support for the model: computer use, which the tester relies on to operate the portal; the advisor tool, which calls an advisor model; and task budgets. The model also shipped with the same set of tools and platform features as Claude Opus 4.7. The engineer can point the tester at `claude-opus-4-8` and keep computer use, the advisor tool, and task budgets in place.